An escape-room designer's puzzle builder lets staff pick a "second opinion" model from a dropdown. The main model is Claude Opus 5, and the dropdown offers Claude Opus 5 and Claude Fable 5.1. The developer wonders whether those choices survive an upgrade of the main model to Claude Fable 5.2.

They don't. The feature is built on the advisor tool, in beta, where an executor model does the task and an advisor model gives it guidance. A Claude Opus 5 executor can pair with several advisors, and both dropdown entries are among them. A Claude Fable 5.2 executor accepts neither Claude Opus 5 nor Claude Fable 5.1, and naming one as advisor returns a 400 error.

After the upgrade, the only valid values for the advisor's `model` are `claude-fable-5-2` and `claude-mythos-5-2`, so both old entries have to be replaced.